# Operations runbook: starting and stopping the Managed Agents worker service

**Service.** A Python process that serves a self-hosted Claude Managed Agents environment. It uses `EnvironmentWorker`, the SDK's primary worker class, which wraps polling, dispatch and tool execution. The CLI offers `ant beta:worker poll` as an alternative.

**Start.** Set `ANTHROPIC_ENVIRONMENT_KEY` and `ANTHROPIC_ENVIRONMENT_ID`, then launch the script. The client authenticates with the environment key as `auth_token`, and `.run()` loops until cancelled.

```python
import asyncio
import contextlib
import os
import signal
from anthropic import AsyncAnthropic
from anthropic.lib.environments import EnvironmentWorker


async def main() -> None:
    environment_key = os.environ["ANTHROPIC_ENVIRONMENT_KEY"]
    environment_id = os.environ["ANTHROPIC_ENVIRONMENT_ID"]
    async with AsyncAnthropic(auth_token=environment_key) as client:
        worker = EnvironmentWorker(
            client,
            environment_id=environment_id,
            environment_key=environment_key,
            workdir="/workspace",
        )
        task = asyncio.create_task(worker.run())
        loop = asyncio.get_running_loop()
        for signum in (signal.SIGINT, signal.SIGTERM):
            loop.add_signal_handler(signum, task.cancel)
        with contextlib.suppress(asyncio.CancelledError):
            await task


asyncio.run(main())
```

**State in the sandbox.** Anthropic stores the agent's skills and the contents of attached memory stores. Copies are placed in the sandbox for the session, and memory changes sync back to Anthropic.

**Stop.** Send `SIGTERM` or `SIGINT` and wait for the process to exit. Either signal triggers `task.cancel`. Once cancelled, the worker stops its in-flight work item and uploads changed memory files before exiting, and `contextlib.suppress(asyncio.CancelledError)` absorbs the cancellation at `await task`.

**Do not** kill the process to stop the service. Cancelling the task is the path that performs the stop and the memory upload.